A developer is building a gardening advice app and wants Claude to answer from a few trusted horticulture sites. She has a quick question-and-answer screen and also plans a longer-running research agent, so she needs to know whether both can be kept to chosen sites.

Web domain restrictions on Claude Platform cover both designs. They control which sites Claude's `web_search` and `web_fetch` tools can reach, through either an `allowed_domains` list or a `blocked_domains` list. Two APIs offer them, at different stages. In the Messages API the status is Available. In Managed Agents the status is Beta, and the `managed-agents-2026-04-01` beta header is required.

On the Claude API, her question screen can use the Messages API version with no beta header for this feature. The research agent can use the Managed Agents version, as long as she plans for its beta status.